**Picking a screen-control version for a timetable bot**

Each term, a school's automation fills in a scheduling program by clicking through its screens, using Claude's computer use tool with the type `computer_20250124`. After a model change, the Claude API returns a 400 error because the new model doesn't accept that tool version. The developer has two ways to send one that it does accept.

If the model supports the computer use toolset, she replaces the old type with `computer_toolset_20260801`. The same swap applies to `computer_20251124`. Renaming is only the first step: the migration from `computer_20251124` to the toolset involves other changes that she must also make.

Alternatively, she sends the earlier tool version listed for her model and platform. The listing depends on both, and an earlier version is not guaranteed to exist. Adding the rejected version's beta header does not clear the error.